The `tres-asset-balance-validation` skill of the TRES Finance plugin for Claude Code limits token amounts in its TRES-versus-DeBank report to at most 3 decimal places. Amounts of 1,000 or more take comma separators, as in `846,492.356`. Smaller amounts get 3 decimals, as in `0.386`. Anything below 0.000001 switches to scientific notation such as `3.54e-07`, and null or missing values show an em dash.

```javascript
function formatAmount(n) {
  if (n === null || n === undefined) return '\u2014';
  if (Math.abs(n) < 0.000001) return n.toExponential(2);
  if (Math.abs(n) >= 1000) return n.toLocaleString('en-US', {minimumFractionDigits: 2, maximumFractionDigits: 3});
  return n.toFixed(3);
}
```